In the FDA clinical protocol template of the clinical-trial-protocol skill (Anthropic's anthropics/healthcare repository), Section 9.4.3 asks which statistical procedure will analyze each secondary endpoint. Its examples are multiple regression, repeated measures mixed models, logistic regression and Analysis of Covariance (ANCOVA). The protocol should describe the covariates and factors in the model, give a rationale for the covariates, and explain how they will be selected to achieve a parsimonious model. If the decision to specify covariates is deferred to the statistical analysis plan (SAP), the protocol is to say so there.